**The `auto` permission policy: how the server decides**

In Claude Managed Agents (beta), a permission policy governs whether a tool call may run. Two policies are fixed rules: `always_allow` lets every call through, and `always_ask` holds every call for approval. The third, `auto`, is a judgment that the server makes about each call before that call executes.

The evaluation draws on context. Inputs include which tool is being called, the input of this particular call, the calls the agent made earlier, and your intent, which means what you have asked for. Because the context varies, two calls to one tool can receive different treatment.

Every evaluated call ends in one of three ways:

* **Allowed.** The server determines that the call is safe, and the call proceeds just as it would under `always_allow`.
* **Denied.** The server evaluates the call as high-risk and refuses it.
* **Paused.** The server reaches no determination, so the call waits for you, as under `always_ask`.

A high-risk denial does not end the session. The agent gets a tool result with `is_error` set to `true` and the content `Permission to use {tool_name} has been denied.`, and the session carries on. Your client has no way to overturn that denial.

Intent has a precise origin: the content you post in `user.message` events. It carries real weight, since it can lead the server to allow a call that it would have denied otherwise. That weight has a limit, because some calls are evaluated as high-risk regardless of who requests them.

Other content in the session has a different status. Tool results, fetched webpages, MCP server responses and messages between session threads are not counted as your intent. The server can read them all the same, and what they say can affect a later decision.